# Decision guide: can this claim go in the proposal?

The grant-rfp-writer skill in Anthropic's Small Business plugin asks for specific writing and also forbids invention. Its drafting reference supports the following questions for any claim in a grant or RFP response.

**Is the claim only an adjective?** Replace it with sourced numbers. The reference says "extensive experience" scores below a statement giving a start date, an annual count and a measured outcome, because numbers with sources beat adjectives.

**Does it concern past performance, staff credentials, program outcomes, financials or partnerships?** These five categories fall under the skill's honesty line, which tells Claude never to fabricate them. For a federal application, the certification page declares the submission true and complete, and false statements carry consequences under the False Claims Act. The reference says a single invented sentence creates that exposure.

**Is it slightly better than the truth?** That is the realistic failure, and the reference lists its forms:

- a service figure of "over 500" students when 380 is the real number
- "certified" in a bio when the certification has lapsed
- a partner named before agreeing
- a past contract described as a little larger in scope than it was
- an outcome percentage with no source

All can be checked, and several are.

**Is the true figure unavailable right now?** Leave a gap marker, a note in the draft asking for the missing item, rather than guessing. Five minutes of the owner's time beats an invented figure that looks authoritative and survives into three future proposals.

**Is any marker still present at the end?** Then the response does not go out. The pre-submission check greps for every marker and blocks on whichever remain.